`always_ask` is the Claude Managed Agents (beta) permission policy to use when a person must approve each tool call, because every call waits for approval. `auto` doesn't meet that requirement: the server decides, and it can run a call without approval. `always_allow` runs calls without a check, so use it on an MCP toolset only for an MCP server that you trust.